**First-week notes: using Claude's thinking on Microsoft Foundry**

*Monday.* I wanted to know whether my deployment limits which Claude models can think, meaning reason through a problem before the answer begins. It doesn't. Foundry offers thinking on all models through the Messages API. Claude Models on Google Cloud (Google managed) has the same listing. On neither of the two is Managed Agents listed for thinking, so my plan is built on Messages API requests.

*Tuesday.* I had expected to need a flag. The Messages API has thinking on by default, with no `thinking` field required. The exception is any case where it is off by default, and there the request must set `thinking`. Setting the field also lets me ask for a readable summary:

```json
{"type": "adaptive", "display": "summarized"}
```

That object is the value of `thinking`. The summary doesn't change the cost.

*Wednesday.* A colleague proposed reusing one `thinking` value for every model we try. That is unsafe. No Claude model is without thinking on a supported platform, but each has its own default and its own set of accepted values. I now check the thinking configuration reference whenever a model name changes.

*Thursday.* Routine requests felt slower and pricier than they needed to be, and my first idea was to move them to a different model. Effort was the better tool. It governs the number of tokens Claude spends on a response, so one model can serve both quick and deep work. I lower it for routine traffic and raise it where answers to hard questions come back shallow.